A surgeon planning a small device study has decided against checking effectiveness midway, and a colleague asks how participants will be protected if nobody looks until the end. Anthropic's clinical-trial-protocol skill, a Claude Code skill that drafts preliminary drug and device protocols, covers this case in Section 9.4.6.

When a trial has no interim analyses, the skill has the protocol state that there are no formal efficacy or futility analyses and that the study continues to full enrollment unless safety concerns arise. Safety oversight still runs throughout. Investigators monitor safety continuously. A DSMB (data and safety monitoring board) or SMC (safety monitoring committee) reviews aggregate data at a frequency the protocol states and operates under a charter. The DSMB may recommend terminating the study.